A media company keeps a spreadsheet, filled in by hand, of who can reach the plugins that individual editors have built. It goes stale quickly, and a developer wants to generate it from live data.

The Plugins API for Claude Enterprise provides `GET /v1/organizations/plugins/{plugin_id}/shares`, which lists who the owner of a member-owned plugin has shared it with. It requires an Enterprise Admin API key with the `read:plugins` scope. Results are ordered by `granted_at` descending, so the latest timestamps come first.

Each share points at one of three kinds of target:

- `organization`: every member
- `rbac_group`: a group
- `organization_member`: a named member

The `target_type` filter narrows the list. For a tab that shows only plugins opened to the whole company, the script filters on `organization`.